**Set up push updates** appears on the **Plugin submitted for review** page when a developer submits a plugin to Anthropic's directory and keeps **GitHub push webhook** as the way new versions arrive. Setting up the webhook requires admin access to the repository on GitHub. To do it later, open the plugin from **Submissions** in the developer portal and select **Set up** under **Updates** on the **Settings** tab.